Memories and Autofix + Remediation guidance are two of Semgrep's features powered by large language models, including Claude, as listed in Anthropic's case study. Memories learns and stores critical, security-relevant context about an environment while users triage findings and fix issues, which eliminates future false positives. Autofix + Remediation guidance suggests one-click code fixes for vulnerabilities and gives developers the context they need to understand the changes and feel confident merging them.